# How to begin with the Zapier for Home Services plugin

Zapier for Home Services is a Claude marketplace plugin for the office work of home service businesses. The steps below give one workable order for a company that is starting with it.

1. **Check the trade.** The plugin is built for plumbing, HVAC, roofing, electrical, cleaning and landscaping companies.

2. **Set up the connections.** The `home-services-setup` component sets up Zapier for a business in any of those six trades. It connects Jobber, Housecall Pro, ServiceTitan or JobNimbus, plus one lead source, which is a service that new customer inquiries come from.

3. **Look up a record.** Use `job-lookup` to find a customer, job, quote, estimate or invoice through Zapier in Jobber, Housecall Pro, ServiceTitan or JobNimbus. The same component adds notes or updates status. It covers other tools as well, among them ServiceM8, Workiz and AccuLynx.

4. **Bring in new leads.** The `new-lead-intake` component captures home service leads through Zapier from Yelp, Angi, Thumbtack, CallRail and Facebook Lead Ads. It adds them to Jobber, Housecall Pro or ServiceTitan and texts them back fast.

5. **Choose how to run the work.** The plugin's tasks can be done a single time from a chat or kept running as an automation.

A JobNimbus user should note one difference among these steps. JobNimbus is named for `home-services-setup` and for `job-lookup`, whereas the destinations named for `new-lead-intake` are Jobber, Housecall Pro and ServiceTitan.